**Our identity provider refuses `127.0.0.1` redirect URIs and only takes `localhost`. I thought Claude Desktop was hardwired to the IP address?**

It was before Claude Desktop v2.110.0 (2026-09-15). That release added a `redirectHost` value to `bootstrapOidc`, `inferenceGatewayOidc` and `inferenceVertexWorkforceOidc`. It accepts `127.0.0.1` (the default) or `localhost` and sets the host in the browser sign-in's redirect URI, `http://<host>:<port>/callback`. Set it to `localhost` for your provider, and register exactly the URI you use.

Watch for older devices. Releases before v2.110.0 ignore `redirectHost` and keep using `http://127.0.0.1:<port>/callback`, so a `localhost`-only registration still fails sign-in on them until they update.